Course administrators at an e-learning company mostly ask their assistant to look up a student, check an enrollment or send a reminder. Still, every turn is heavy, because the developer wired in a handful of MCP servers, which supply outside tools, and their definitions number in the hundreds.

On the Claude API, each tool definition attached to a request counts as input on every turn, used or not. Tool search with deferred loading fixes this by loading a definition only when it is needed. The developer marks the rarely used tools `defer_loading` and puts them behind tool search, so Claude finds them on demand.

Not everything should be deferred. The 3 to 5 most used tools stay loaded, which lets Claude call them without searching first. For this assistant, those are the student lookup, the enrollment check and the reminder.